**Q: Some of our products are sold in several versions under one listing. Does the merchant agent in anthropics/commerce-agents reprice the whole listing at once?**

It works per variant instead. The `merchant_agent` package calls such a listing a family listing. In `types.py`, a family has `options` and `variants`, and each variant carries `option_values` and `variant_of`. A gate in `gates.py` called the options hold means that a family listing is priced and restocked per variant.

When implementing the `MerchantBackend` interface for a catalog like yours, read `docs/backends.md` in the repository. It covers listings with variants, and it also explains what to return for a figure the platform cannot supply.